**Design note: where credential replacement and memory maintenance run**

**Scope.** Our agents use Claude Managed Agents (beta, header `managed-agents-2026-04-01`) with `limited` cloud sandboxes. Some Claude API calls are rejected from those sandboxes, with errors that vary by whether the key belongs to the session's organization or to another one. Anthropic's lists of failing calls do not cover everything the API rejects, so we do not treat absence from a list as permission.

**Decision 1: vault replacement runs in CI.** Removing a vault or vault credential and creating its successor both happen in CI; a developer machine or our servers would serve equally. From the sandbox, our own organization's key can archive or delete without hitting these errors, but the credential, or every credential in a removed vault, becomes unusable for good, and the create call that follows can fail with any key.

**Decision 2: memory store maintenance through the API leaves the sandbox.** Creating, updating and deleting memory stores or memories, archiving a store and redacting a memory version all return 403 today, regardless of the key's organization. Agents keep working with the files mounted under `/mnt/memory/`, within each store's access mode, because only API calls are restricted.

**Decision 3: some inspection and cleanup may stay.** With a key from the session's organization, the errors do not touch reading or archiving agents, sessions, environments or deployments, deleting sessions or environments, or reading and deleting session resources. Sandbox code limited to those operations can remain where it is.